**Q: We're on Claude Platform on AWS. I copied the `api.anthropic.com` cost example with a bearer key. Is that how it works for us?**

Claude Platform on AWS uses its own regional URL, and the request is signed with SigV4 using your AWS credentials. The beta Get Cost By Dimension call looks like this:

```bash
curl -G https://aws-external-anthropic.$AWS_REGION.api.aws/v1/organizations/analytics/cost \
    -H 'anthropic-version: 2026-10-21' \
    -H 'anthropic-beta: analytics-usage-cost-2026-08-24' \
    --aws-sigv4 "aws:amz:$AWS_REGION:aws-external-anthropic" \
    --user "$AWS_ACCESS_KEY_ID:$AWS_SECRET_ACCESS_KEY" \
    -H "x-amz-security-token: $AWS_SESSION_TOKEN" \
    -H "anthropic-workspace-id: $ANTHROPIC_AWS_WORKSPACE_ID" \
    -d 'starting_at=2026-09-01T00:00:00Z'
```

The region appears twice, in the hostname and in the `--aws-sigv4` value. The access key ID and secret go in `--user`, the session token goes in the `x-amz-security-token` header, and the workspace ID goes in the `anthropic-workspace-id` header.